**Code review: paging after an upgrade to anthropic-sdk-java 2.0.0**

A pull request moves a Java service from version 1.3.0 of the Anthropic Java SDK to 2.0.0 (released 2025-05-22). The author replaced the old `getNextPage` call like this, where `page` is a page object returned by the SDK:

```java
while (true) {
    handle(page);            // application method
    page = page.nextPage();
}
```

**Comment 1, blocking.** The rename to `nextPage()` is right, but the loop fails on the last page. In 2.0.0, `nextPage()` and `nextPageParams()` (which took the place of `getNextPageParams`) return non-optional types, and they throw when no further page can be fetched. Check `hasNextPage()` before either call:

```java
handle(page);
while (page.hasNextPage()) {
    page = page.nextPage();
    handle(page);
}
```

The author noted that 1.3.0 (2025-04-30) had made pagination robust to missing data. That improvement, which shipped alongside support for setting the base URL through an environment variable, does not remove the need for the guard in 2.0.0.

**Comment 2, blocking.** Two fields still refer to `AutoPager` on a particular `*Page` type. Version 2.0.0 extracted auto pagination into shared classes, so these fields should use `AutoPager` from the `core` package. Their `*PageAsync` counterparts should use `AutoPagerAsync` from the same package.

**Comment 3.** The asynchronous export job needs the new `AutoPagerAsync` usage. Register the per-item callback with `.subscribe(...)` on the returned object. To learn when the job has handled every item, use the future from `onCompleteFuture()`. The cancel path should call `.close()`, which stops auto-paginating early.

**Comment 4.** The release also improved some class names, so check other imports before merging.